Update External Key is a beta endpoint of the Claude API, called as `POST /v1/organizations/external_keys/{external_key_id}`. It performs a partial update of an external key config, the organization-level CMEK (customer-managed encryption key) configuration that workspaces attach to. Only the fields present in the JSON body are changed, and every omitted field keeps its current value. A body such as `{"display_name": "prod-us-key"}` therefore renames the config and leaves `geo` and `provider_config` as they were.